Working with one's padlets, the collaborative boards on the Padlet platform, from inside a conversation with Claude requires a link between Claude and the user's own Padlet account. That link is made via OAuth authorization. The marketplace entry that provides it carries the tagline "Create and manage padlets" and is the Padlet connector for Claude.